Xcode's agent skills ship with Xcode to guide coding agents, and one of them helps get an app's layout ready for the iPhone Duo. Before running a layout check on an iPhone Duo in the iOS Simulator pane of Claude Code Desktop (public beta on macOS), Claude may ask whether to export these skills to your personal skills folder. The export reaches beyond the current app: once the skills are in that folder, Claude Code loads them in your other projects as well.